**Q: We're an engineering-led shop using Claude Code. Can the repo itself be the official record for our specs and plans, with the ticket system secondary?**

It can. Claude Academy's AI-native SDLC playbook calls this configuration "the repo as the source of truth." The Markdown artifacts, such as `spec.md` and `plan.md`, are the authoritative record, and the legacy system references files within commits. For engineering-led organizations, the playbook says this can be one of the cleanest setups, since every record lives in one tool with one timestamp authority. It is one of several configurations, and the source of truth is chosen per artifact, so you can apply it to some artifacts and keep a legacy tool authoritative for others.